**Fields of a Claude telemetry destination**

Besides its endpoint URL, a telemetry destination in the Claude Console, which receives Claude API spans (beta), has four fields. Request headers holds your backend's auth header, and its values become write-only after saving. Content mode is either Metadata only or Full content; it is independent of the SDK's `traces.content_mode`, so each needs a deliberate choice. Workspaces can be All, selected, or all except. Maximum content size is optional: left empty, it allows up to 8 MiB per span, and it should be lowered for backends with small field limits.